**Q: Who holds the rights to the Teaching AI Fluency course on Claude Academy, what license is it under, and did anyone outside Anthropic back it?**

Teaching AI Fluency is copyright 2025 Rick Dakan, Joseph Feller, and Anthropic, so the two professors who partnered on the course are named alongside the company. It is released under the CC BY-NC-SA 4.0 license. As for outside backing, the work was supported in part by the Higher Education Authority (Ireland), and that support came through the National Forum for the Enhancement of Teaching and Learning.